**Q: For Zoom's Server-to-Server OAuth I just need a client ID and secret, like most OAuth setups I've done, yes?**

Not quite: there is a third credential. According to the OAuth flows guide in the Zoom plugin, a partner-built Claude plugin in anthropics/knowledge-work-plugins, Server-to-Server (S2S) OAuth requires an Account ID along with the Client ID and Client Secret.

The guide describes S2S OAuth as the flow for backend automation on your own Zoom account, in cases where the job needs account-wide API access and no end user has to interact with anything. If your integration fits that description, gather all three values before requesting a token.